A site reliability engineer is building a status board for jobs that run in her company's self-hosted Claude sandboxes. She guessed at labels such as "running" and "done", and her color rules never match anything.

The values she needs come from the `state` field of the `BetaSelfHostedWork` object in the Claude API (beta), the object that represents a work item in a self-hosted environment. `state` holds the item's current state and takes exactly five values: `"queued"`, `"starting"`, `"active"`, `"stopping"` and `"stopped"`. Her board should match those strings in place of her guesses. One transition is tied to a specific call: the Acknowledge Work endpoint moves an item from `"queued"` to `"starting"`, and the pre-built environment worker in the SDKs and CLI makes that call automatically.